An account manager wants to show a customer a sales summary from the Claude for Manufacturing plugin without revealing the shop's margin, and also notices that one document came back in the plant's format instead of the plugin's usual look. Two rules for command-center pages, the summary pages that runs feed, explain this. First, sensitive values follow the audience rule described in `secret-config.md`: a Sales page shown to a customer carries no margin line, while the internal one may. The account manager should therefore show the customer version, not the internal one. Second, house style applies, so pages render according to `artifact-style.md`. The exception is a controlled document, which keeps the plant's own template.